**What's the exact call to delete a Claude Tag session?**

*Have the session ID. Need the curl.*

Put a Compliance Access Key with the `delete:compliance_user_data` scope in `ANTHROPIC_COMPLIANCE_ACCESS_KEY`, swap in your session's ID, and run:

```bash
curl --request DELETE "https://api.anthropic.com/v1/compliance/apps/sessions/remote/cse_01SdWvXyZaBcDeFgHjKmNp9Q" \
  --header "anthropic-version: 2026-10-21" \
  --header "x-api-key: $ANTHROPIC_COMPLIANCE_ACCESS_KEY"
```

Each request handles one session, so repeat it for every ID you want removed. A `200` response is your confirmation that the session is deleted. Check the ID before sending, because a deletion is permanent and can't be reversed. The endpoint is in beta and is available on the Enterprise plan with the Compliance API enabled.